A product manager wants users to choose which model answers them, and her team worries that this means maintaining a duplicate agent for every choice. Anthropic's road trip planner quickstart avoids the duplication with a Claude Managed Agents feature for overriding agent settings per session.

Every session in the app is created with the `agent_with_overrides` selector, and the call is in `src/app/api/session/route.ts`. The app's model picker adds a `model` override to that selector. The result is the same stored agent rerun on a different model. Because the change is applied when the session is created, there is still one agent, with no per-user copies and no new agent versions published.